State, classification and title must line up together before Anthropic's employment-legal plugin raises a concern that a departing worker was wrongly treated as exempt. The title needs to include, in any letter case, "supervisor," "lead," "coordinator," "analyst," "administrator" or "specialist," or be an equivalent-scope title the practice profile marks as risky. The worker must be exempt (salaried, no overtime). The state must have a high exempt salary threshold, namely CA, NY, WA, CO or AK, plus any the configuration's `## Wage & hour` heading adds. Meeting all three triggers the termination-review skill's exempt misclassification flag.